**MCP tool name over 128 characters in Claude Code**

An MCP tool's full name in Claude Code takes a form such as `mcp__<server>__<tool>`, and the Claude API accepts at most 128 characters for it. When a server lists a tool whose full name is longer, Claude Code leaves that tool out of the set it sends to Claude. The same server's other tools keep working. Before v2.1.292, Claude Code sent the tool anyway.